**The prefix hierarchy, read through tool behavior**

A Claude API request that uses prompt caching is cached as a prefix with three levels in a fixed order: `tools`, `system` and `messages`. Invalidation flows forward, so a change at one level discards that level along with whatever follows it. The cost of a tool-related change depends on how early in the prefix it lands, and the built-in tools illustrate several positions.

The earliest position is the tool definitions. Modifying them invalidates all three levels.

The web tools act one step later. If web fetch is enabled in one request and absent from the next, or the other way round, the system and messages caches are invalidated. Web search follows the same pattern, and the effect is symmetric: switching it off invalidates system and messages no less than switching it on. An application that alternates the setting invalidates those two levels at every alternation.

Screenshots act on the last level. Computer use and browser use conversations can contain them, and whether they are present affects the messages cache. This is an instance of the general rule that toggling images between present and absent invalidates messages.

Tool search adds capability without altering the prefix. A deferred tool, one that uses `defer_loading`, is left out of the system-prompt prefix. Once tool search discovers it, the definition is appended inline to the conversation history in the form of a `tool_reference` block. Since the cached prefix is untouched, a conversation can begin with a small cached set of always-loaded tools, gain others along the way and keep the same cache hit on every turn.